New hires at a publishing house report that the company login option they were told to click is missing from the Claude sign-in page. Greta, the office IT administrator, wants to know whether someone hid it.

She checks Claude's Compliance API activity feed, GET `/v1/compliance/activities`, for `org_idp_connection_updated` records, which log changes to an identity provider connection's settings. The optional boolean `shown_at_sign_in` says whether the sign-in page offers the connection after the change. It is set only when `action` is `shown_at_sign_in_changed`, so a missing value on another kind of update, such as a rename, says nothing about visibility. Her Python check on each parsed record tests the action first:

```python
if activity["action"] == "shown_at_sign_in_changed":
    print(activity["display_name"], activity.get("shown_at_sign_in"))
```

A printed `False` means that this change left the connection off the sign-in page.